Picking up a task before anyone requests it is the job of Anthropic's proactive agent. The agent also checks connected tools like the user's email and calendar. Anthropic's name for this product is Claude Duet, and its research preview ended on December 10, 2026.